An app for home inspectors cuts each job's notes into small pieces and runs photos through a separate captioning step before asking Claude Fable 5 for a report. The developer assumed that the model took only short text.

Claude Fable 5 accepts both text and images as input and produces text, so the photos can go in alongside the notes. Its context window holds 1M tokens, which leaves room to send a job's material together when it fits. The written report can run to 128K tokens, the max output limit on the synchronous Messages API.

The developer should also keep a date in mind. Claude Fable 5's training data cutoff is January 2026, and so is its reliable knowledge cutoff, the date through which its knowledge is most extensive and reliable. Newer inspection rules belong in the prompt.